**What exactly does the API compare when I return a thinking block?**

*Experienced with the Messages API, evaluating Claude Sonnet 5.6. I want the precise rule.*

Three things that come before the block must be unchanged: the system prompt, the tools, and the earlier messages. The API runs this check whenever you send a thinking block back in the conversation history.

On Claude Sonnet 5.6, a Messages API request that fails the check returns a "bound to a different conversation" 400 error by default. A clean record on Claude Sonnet 5.5 proves little, because the same request might succeed on that model. Before you switch, audit your code for anything that edits earlier turns, such as rewording a past message or changing the system prompt partway through a conversation.